`CLAUDE_CODE_SUBPROCESS_ENV_SCRUB` is an environment variable added in Claude Code 2.1.83. Setting it to `1` strips Anthropic and cloud provider credentials from subprocess environments. Three kinds of subprocess are covered: the Bash tool, hooks, and MCP stdio servers. Claude Code is Anthropic's agentic coding tool for the terminal, and the changelog writes the setting in this form:

```bash
CLAUDE_CODE_SUBPROCESS_ENV_SCRUB=1
```